Some files in the Claude Files API expire and others do not, so Java code that reads the expiry must allow for a missing value. The Anthropic Java SDK (2.56.0 or later, no beta header) represents this with an `Optional`, where emptiness means the file has no expiry. The accessor is `expiresAt()` on `FileMetadata`.

```java
FileMetadata temporary = client.files().upload(
    FileUploadParams.builder()
        .file(Paths.get("/path/to/doc.pdf"))
        .expiresInSeconds(86400L)
        .build());
System.out.println(temporary.expiresAt());
```